Three hundred apartment listings must be checked against a renter's wish list each time someone runs a search on a relocation service. At present a single frontier Claude model plans the search, reads every listing and writes the shortlist, and the reading accounts for most of the tokens.

One of the two common patterns for combining Claude models fits here: an orchestrator with workers. The orchestrator hands out work. The workers are the lower-cost models, and they take on the bulk work that the orchestrator delegates.

In this service, the frontier model remains as orchestrator, and the listing checks go to workers. Claude Haiku 5.5 is one candidate for a worker, because it is the starting point for the lowest latency and price, and subagent tasks are among its example use cases. With the listings moved to workers, most tokens are billed at the lower rate.